**Thresholds and triggers in context management: a textbook passage on Claude Sonnet 5**

A context lifecycle lever acts on an agent's prompt only after some condition is met, so its settings decide how often it runs. On August 19, 2026, Anthropic measured three levers on a Claude Sonnet 5 agent that triaged 20 issues and on a long variant of that job. Each lever was added to a baseline that already had prompt caching and input trimming (image resizing and tool search) switched on. That baseline cost $0.42 USD a run on the 20-issue job and $1.09 USD on the long one.

*The prune* rewrote search results longer than 2,000 characters. No result on the 20-issue job passed that length, so it changed nothing there. On the long job it made the run 39% cheaper, although the share of prompt tokens read from the cache dropped from 95% to 85%.

*Compaction* was triggered by input size: 50,000 tokens on the 20-issue job, 80,000 on the long one. The shorter job reached its trigger once, near the end of each run, and saved 7%. Anthropic's chart treats any change under 10% as no change. The long job saved 32%.

*Context editing* clears tokens from the prompt, and in both jobs it kept the three most recent tool uses. On the 20-issue job it removed at least 2,000 tokens after the prompt passed 20,000, and cost rose 73%. On the long job it removed at least 40,000 after the prompt passed 50,000, and cost rose 4%.

Run length therefore separated the outcomes for two of the levers: the prune and compaction paid on the long job and not on the short one. Context editing lowered cost on neither.